`content_block_start` delivers some content blocks of a Claude API stream complete, with no deltas: `redacted_thinking`, server-tool results and MCP tool results arrive this way. Other blocks, such as compaction, arrive as a placeholder plus one delta. New block types keep appearing as well. For these reasons the CLAUDE.md file of anthropics/anthropic-sdk-typescript tells contributors to default to passing a whole block through.